The `path` value on a `download_completed` entry gives a downloaded file's location, for example `/home/user/downloads/price-list.csv`. In the Claude API's browser use tool (`browser_toolset_20260801`), `download_completed` is the entry an application puts in a `browser_state` block's `state_changes` array when a download finishes. Sending `path` is conditional: include it only when another tool in the same environment, such as the bash tool or `file_upload`, can read the file at that location. When no such tool can, leave `path` out, and the application-assigned `download_id` is the only identifier the download has.